With an hour before a demo, the developer of a trivia-question generator wants a backup model in place for declined prompts. Client-side fallback in the Claude SDKs takes two steps.

Step one is to add the middleware, code that runs around each request, to the client along with the fallback models. Step two is to send requests through the beta Messages method. In Python:

```python
from anthropic import Anthropic, BetaRefusalFallbackMiddleware

client = Anthropic(
    middleware=[BetaRefusalFallbackMiddleware([{"model": "claude-opus-4-8"}])],
)

response = client.beta.messages.create(
    model="claude-opus-5-5",
    max_tokens=1024,
    messages=[{"role": "user", "content": "Write five trivia questions about famous heists."}],
)
```

The second step deserves a search through the codebase. The middleware is in beta, and the calls it handles are those to the SDK's beta Messages methods, so each call that should fall back needs to use one, as `client.beta.messages.create` does here.